**`client.beta().organization().federation().rules()` in the Anthropic Rust SDK**

`client.beta().organization().federation().rules()` gives Rust code beta access to an organization's federation rules through the Anthropic Rust SDK. The calls go to paths under `/v1/organizations/federation_rules`. It provides `create`, `retrieve`, `update`, `list` and `archive`, with no `delete` method. The awaited result is `Page<BetaFederationRule>` for `list` and `BetaFederationRule` for the other four.

```text
create(RuleCreateParams)      POST /v1/organizations/federation_rules
retrieve(RuleRetrieveParams)  GET  /v1/organizations/federation_rules/{federation_rule_id}
update(RuleUpdateParams)      POST /v1/organizations/federation_rules/{federation_rule_id}
list(RuleListParams)          GET  /v1/organizations/federation_rules
archive(RuleArchiveParams)    POST /v1/organizations/federation_rules/{federation_rule_id}/archive
```